**Naming the MCP server a token is meant for**

When an MCP client asks for an access token, it has to say which MCP server the token will be used at. It says so twice, once in the authorization request and again in the token request, each time giving the server's canonical URI (the resource identifier of RFC 8707 Section 2). All of this is mandatory in the Model Context Protocol authorization specification dated 2026-07-28. The mechanism is Resource Indicators for OAuth 2.0, RFC 8707, and the parameter that carries the URI is `resource`.